Filling up the context window ends a Claude Sonnet 5.6 response, and the Messages API reports that outcome with its own stop reason. A handler carried over from Claude Sonnet 4 may have no branch for it, so the migration should extend that handler. The value to add to the list of recognized stop reasons is `model_context_window_exceeded`.